**Filter out automatic Security posture changes with `actor.service`?**

*The value looks consistent in my data so far.*

Use `actor.type` instead. New values can appear in the fields of Security posture activities in the Claude Compliance API Activity Feed, so a rule that depends on a particular `actor.service` value can stop recognizing automatic changes. The sample rules for security information and event management (SIEM) systems identify those changes by actor type, and they exclude them with this condition:

```sql
actor.type != "system_actor"
```

That condition appears in the rules for accepted risks, for controls attested as Failed, and for editors outside your allowlist. In the first two it matters because an automatic change, such as an attestation that ended (`lapsed`), keeps the attestation's `status`.